**`optionalDependencies` in plugin manifests**

`optionalDependencies` is a Claude Code plugin manifest field that was added in version 2.1.331 on November 23, 2026. It lists other plugins. Those plugins install together with the plugin whose manifest names them, and afterwards each can be disabled or uninstalled on its own, apart from the plugin that listed it.